**Worked example: a nested body field going out, an unlisted property coming back**

Suppose a Go program that uses the Anthropic Go SDK has to exchange two values with no typed counterpart in the library. The `Foo` types in the first step are invented for illustration and are not part of the SDK.

*Step 1: extend the request.* The params struct can hold a first name inside `Data`, but a last name has no field. The value belongs in the JSON body, so the request option to use is `option.WithJSONSet()`. Had it belonged in the query string, `option.WithQuery()` would be the choice.

```go
params := FooNewParams{
	ID: "id_xxxx",
	Data: FooNewParamsData{
		FirstName: anthropic.String("John"),
	},
}
client.Foo.New(context.Background(), params, option.WithJSONSet("data.last_name", "Doe"))
```

The first argument, `"data.last_name"`, is a path in the syntax of the tidwall/sjson library. It addresses a nested position, so the body that goes out carries `last_name` with the value `"Doe"` inside the `data` object.

*Step 2: inspect a response.* Undocumented response properties are read as raw JSON in string form, from the response struct. This step makes a Messages call to Claude, with `my_field` as a placeholder property name:

```go
message, err := client.Messages.New(context.TODO(), anthropic.MessageNewParams{
	Model:     anthropic.ModelClaudeOpus5_6,
	MaxTokens: 1024,
	Messages: []anthropic.MessageParam{
		anthropic.NewUserMessage(anthropic.NewTextBlock("Name three prime numbers.")),
	},
})
if err != nil {
	panic(err)
}
fmt.Println(message.JSON.ExtraFields["my_field"].Raw())
```

The struct has no definition for `my_field`, so the lookup goes through `ExtraFields`. That member is a `map[string]respjson.Field`: the key is the property name, and `Raw()` on the value yields its JSON text.